The Claude Console's Security page, at platform.claude.com/settings/security, holds the IP allowlist settings (beta) for a Claude Platform organization. Setup goes in this order:

1. Turn on the **IP allowlist** toggle.
2. Click **Add entry**.
3. Type one or more addresses or ranges, separated by commas, and press Enter.
4. Click **Save** and confirm.

Switching the toggle has no effect by itself, because nothing changes until the save.